A developer inheriting an old demo clones it, opens a coding assistant in the folder and types only "hi", unsure what the project expects of her. The repository is anthropics/riv2025-long-horizon-coding-agent-demo, which was built for the AWS re:Invent 2025 demo and is now archived and unmaintained. Its CLAUDE.md file gives Claude Code sessions context about the repository, and it covers exactly this opening.

The file tells Claude Code to run an onboarding flow when the user's first message is a greeting ("hi", "hello"), "help", "get started", "setup", "how do I use this", or anything else that names no concrete task. Her greeting therefore qualifies. A colleague who arrives with a specific task is handled differently: the file says to skip the onboarding flow entirely in that case.